**Agent keeps hitting the same error: does it know to escalate?**

*My Claude Haiku 4.5 coding agent consulted the advisor at the start, then looped on one failing build. Is the advisor a one-time thing?*

It isn't. Anthropic's Haiku coding system prompt block for the Claude API's advisor tool (beta) gives the executor three more reasons to call the stronger advisor model, and recurring errors fall under one of them:

```text
Also call advisor:
- When you believe the task is complete. BEFORE this call, make your deliverable durable: write the file, save the result, commit the change. The advisor call takes time; if the session ends during it, a durable result persists and an unwritten one doesn't.
- When stuck -- errors recurring, approach not converging, results that don't fit.
- When considering a change of approach.
```

Note the ordering for the completion consult: the work is written, saved, or committed beforehand, because only a durable result survives a session that ends mid-call. The block targets predominantly coding or write-task workloads.